An application that must observe every state transition in Claude Managed Agents (beta) has to reconcile by listing or fetching resources through the API, because webhooks don't act as a durable log. An event whose last delivery attempt fails disappears silently, with no later queue. The cause is the retry policy: per endpoint and event, Anthropic tries up to three times, waiting 5 to 120 seconds under jittered exponential backoff, and doesn't retry a response that triggers auto-disable.